Six division heads at a large engineering group have each sent Fatima their own goal for Claude Enterprise, and her draft plan now reads like six separate projects. A Claude Enterprise rollout objective should instead name a single company-wide ambition, whatever the size of the company. It needs to be specific: what success looks like and how the vision will be communicated to employees. The differences between divisions still have a place, but they enter later, through rollout phasing and through the audiences the company measures for, not through per-unit goals. Fatima should replace the six goals with one ambition, add any constraints particular to the company or its teams, and save the division heads' input for phasing and measurement.